**Q: My agent on Claude Managed Agents writes very little but searches the web constantly and stays up for ages. Would a spending cap even notice?**

It would. The session budget, which is the dollar cap on one Claude Managed Agents session, applies to the session's list cost, and the platform meters three things toward that cost: tokens, web searches, and session running time. A session that is light on tokens still moves toward its cap through the searches it makes and the time it runs. Enforcement belongs to the platform, so it does not rest on the model limiting itself, and the budget works on any model that has a list price. On reaching the cap, or a fraction past it, the session pauses with `stop_reason: budget_reached`.